When an advertiser is unsure whether conversions from their site are reaching Realize, the question turns on the Taboola Pixel: is it set up properly, does it really fire, and do its conversions arrive in Realize? The Realize Plugin for Claude handles these checks, and then routes the fix, through a component named diagnose-tracking.